**After any pause I wait for `workflow_run.status_running` before I flip my UI back to "active". That always comes on resume, right?**

Only for one kind of pause. In Claude Managed Agents (beta), a dynamic workflow run pauses when the session reaches its budget, the spending cap set when the session was created. Runs that the budget paused resume when you raise or remove the budget, and `workflow_run.status_running` is sent again on each of those resumes.

Interrupts are different: a resume after an interrupt might not send `workflow_run.status_running` at all. A UI that blocks on that event could keep showing a paused run that has in fact resumed. Expect repeats of the event for the same `workflow_run_id` after budget pauses, and don't make it a requirement after an interrupt.